**Q: My long Claude Code conversation got compacted, and now Claude acts as if my skills are gone. Do I have to start a new session?**

No, a slash command brings them back within the same session:

```
/reload-skills
```

This command re-sends the full skill list to Claude, and that is the way to get skills back after compaction. Claude Code 2.1.299, released October 14, 2026, improved `/reload-skills` so that the command itself says it re-sends the complete list. Whenever skills appear to be missing after a conversation has been compacted, run it before trying anything more drastic.